**The `commit-and-pr.md` command file in anthropics/claude-code-action**

The GitHub repository anthropics/claude-code-action holds Claude Code Action, a general-purpose Claude Code action for GitHub pull requests (PRs) and issues that can answer questions and implement code changes. One file in the repository is a short instruction to Claude, stored at `.claude/commands/commit-and-pr.md`. Its full text reads:

```
Let's commit the changes. Run tests, typechecks, and format checks. Then commit, push, and create a pull request.
```

The instruction has three sentences. The opening one states the goal, which is to get the changes committed. The second names three kinds of verification: tests, typechecks and format checks. The third begins with "Then" and lists three delivery actions: commit, push, and create a pull request. That word fixes the order, so the checks come before anything is committed or pushed.

Followed in sequence, the file asks Claude for six things:

1. Run the tests.
2. Run the typechecks.
3. Run the format checks.
4. Commit the changes.
5. Push.
6. Create a pull request.

The file is written in plain English rather than as shell commands. It refers to the checks by category, and its text names no test runner, type checker or formatter. It also gives no commit message, branch name or pull request title. The final step it asks for is the creation of the pull request.